A sociology undergraduate has a topic, urban loneliness, along with twenty articles and no clear question. The paper is due in a month, and he wonders what help he can reasonably ask of the Claude account that his university sponsors.

Claude for Education covers two relevant kinds of task. For research assistance, Claude can generate research questions from his topic, help analyze academic papers, find gaps in his literature review and suggest methodological approaches. For writing support, it can outline papers and essays, give feedback on drafts, help with citations and bibliographies, and suggest ways to improve clarity and structure.

He must follow his university's academic integrity policies while doing so. Claude can help him understand the material and improve his work, but it should not be used to complete assignments that he is expected to do independently.